**Is there an official maximum number of upload attempts?**

*Our worker checks, finds nothing stored, and immediately re-uploads to the Plugins API on Claude Platform. Forever, if need be. What's the platform's cap?*

For this recovery loop, the limit is yours to choose, and you should set one. Two changes are needed. First, wait with backoff between uploads instead of resending at once. Second, when the worker reaches your limit, have it stop, and contact support with the `request_id`, so make sure you log that value. An endless loop is costly because a repeated upload can store another identical version, and a single version cannot be deleted. When counting attempts, remember that with default SDK retries one call can send the upload up to three times.